Server-side compaction is a Claude API feature that automatically summarizes earlier parts of a conversation on the server. The summary lets the conversation continue past the context window limit, where the context window is all the text the model can reference while generating a response. Use compaction when your conversations regularly approach that limit. It is in beta for Claude 4.6 and later models and for Claude Mythos Preview.